`inspection-to-capa`, a Claude for Manufacturing skill, proceeds in seven steps: (1) an inspection result or a suspect lot starts it; (2) write the nonconformance; (3) search history for the same problem; (4) read prior tickets, inspection data and production history together on one timeline; (5) propose ranked candidate causal chains; (6) draft the 8D, the eight-discipline report; (7) produce the customer-facing pack with a redaction pass. The finding that begins the chain may be inspector notes, an inspection export, an operator report or a customer complaint, given in conversation, through Microsoft 365 or pasted in.